# The Candid Connector in Claude: What It Provides

The Candid connector links Claude to Candid's nonprofit and philanthropic data. That data covers 1.9M+ nonprofits and foundations, a body of expert knowledge resources, and Candid's taxonomy, the Philanthropy Classification System. Its uses are organizational research, grant discovery and sector analysis. The integration depends on Claude's ability to use remote connectors, it is offered to users on paid Claude plans, and it is in beta with core functionality available.

Four capabilities make up the connector.

**Organization search.** Claude can look up nonprofits and foundations by name, mission, location, work area or transparency seal. It can also search by leadership demographics: women, BIPOC, LGBTQ+ and people with disabilities.

**Recognition of mentioned organizations.** When the name of an organization comes up in the conversation, the connector identifies it automatically and links it to the official Candid profile.

**Knowledge search.** Candid maintains an expert knowledge base of research reports, training materials, blog posts and curated daily news. Claude draws on it for questions about the sector, such as "What are the latest trends in climate philanthropy?"

**Taxonomy matching.** The connector uses AI to pick relevant terms from the Philanthropy Classification System, working from the description that the user writes.

These capabilities combine within a single request. For the climate philanthropy question, Claude searches the knowledge base for recent articles and research, links the organizations that are mentioned, and synthesizes the findings. For "Find nonprofits working on food access in Seattle that are highly transparent," Claude works out the geographic area and the matching taxonomy terms, and then filters organizations by location, subject and transparency seals.